**My colleague sent a limit increase request this morning for our Claude Platform on AWS org. Can I send a second one this afternoon?**

Not through the form. The allowance is one request every 24 hours for the whole organization, so your colleague's request used it.

The form opens from the **Request higher limits** button at the top right of `platform.claude.com/spending/rate-limits`. It needs the Claude Console Admin role and covers both higher limits and a higher usage tier. Anthropic support reviews each request and replies to the contact email entered on it, so the answer goes to whichever address your colleague typed.

Organizations with HIPAA readiness enabled, a Zero Data Retention (ZDR) arrangement, or customer-managed encryption keys (CMEK) turned on can't use the form at all.